`@anthropic-ai/sdk` (TypeScript), `anthropic-ai/sdk` (PHP), `com.anthropic:anthropic-java` (Java) and `Anthropic` (C#) are Anthropic SDKs for the Claude API, and each has a first release that uses API version `2026-10-21`:

| Language | Package | First version on `2026-10-21` |
|---|---|---|
| TypeScript | `@anthropic-ai/sdk` | 1.0.0 |
| PHP | `anthropic-ai/sdk` | 1.0.0 |
| Java | `com.anthropic:anthropic-java` | 3.0.0 |
| C# | `Anthropic` | 13.0.0 |

Projects that call a model numbered 4.6 or lower on Amazon Bedrock keep their current SDK version for those calls.